# Worked example: one memory store through a session's life

Consider a Claude Managed Agents (beta) session in a `self_hosted` environment, with a `user-preferences` memory store attached. It is served by a Python SDK `EnvironmentWorker`, the helper that polls for sessions and runs their tools, with default settings.

**1. Claim.** On claiming the session, the worker creates the store's local directory, `/mnt/memory/user-preferences/`. A second store would get its own directory under `/mnt/memory/<store>/`. The exact path is available in `mount_path` on the session's memory store resource (`mountPath` in Java and PHP, `MountPath` in C# and Go).

**2. Work.** While the session runs, the worker syncs the store. `memory_sync_interval` (TypeScript: `memorySyncIntervalMs`; Go: `MemorySyncInterval`) sets the minimum gap between syncs, 15 seconds by default. No timer drives it. The worker checks the interval after each call to a tool that runs in your sandbox. If the agent deletes a local file, `memory_sync_deletions` (TypeScript: `memorySyncDeletions`; Go: `MemorySyncDeletions`) decides whether the store loses it too.

**3. Idle.** The user stops replying. Once the idle limit of 60 seconds passes, the worker finishes with the session and removes the local directory. The memories are still in the store, and the session is still open.

**4. Return.** An hour later a user message arrives. This worker or a different one claims the session and downloads the store afresh.

Step 3 could also have been triggered by the session ending or by you stopping its work item, and a graceful stop of the worker clears the directories as well. To lengthen the idle limit, set `max_idle` (TypeScript: `maxIdleMs`; Go: `MaxIdle`) on `EnvironmentWorker`, or `--max-idle` on the `ant` CLI worker. Workers started by the `cma-sandboxes` Helm chart wait 30 minutes, a limit set by `sandbox.idleTimeout`.